More than about 10 drift findings in one privacy policy sweep is the point at which Claude is told to offer a dashboard, and a user's request for one triggers the offer at any time. The proposed dashboard tallies findings by severity and by surface: policy clause, privacy impact assessment (PIA), data processing agreement (DPA) or triage. It also includes a sortable grid listing findings with their source artifact and recommended remediation. These instructions belong to `policy-monitor`, the skill in Anthropic's privacy-legal plugin (claude-for-legal repository) that looks for mismatches between policy and practice.